# Team Briefing: Operating Sessions After Launch

A team adopting Claude Managed Agents has to manage sessions long after creating them. This briefing covers what is available, where, and what remains stored.

**Availability.** Session operations are a beta feature, identified by the beta header `managed-agents-2026-04-01`. They are offered, in beta on each, through Amazon Bedrock, Claude Platform on AWS, Claude Models on Google Cloud (Anthropic managed), and the Claude API.

**The five operations.** An existing session can be retrieved, listed, updated, archived, or deleted.

**What an agent update touches.** You can revise the session's `agent.tools` and `agent.mcp_servers`, along with their permission policies and per-tool web settings such as domain filters. Doing so requires no new agent version. The effect is confined to the session, so a change made during an incident is not written back to the agent that the session came from.

**What archiving does to status.** An archived session reports `terminated`, meaning that it has ended. An unrecoverable error produces the same status, so a count of terminated sessions mixes both causes. Sessions that finish their work report `idle`.

**What is retained.** Sessions hold state, and a transcript remains until you delete it. Managed Agents sessions do not qualify for zero data retention (ZDR), apart from self-hosted Managed Agents under Legacy ZDR. A cleanup job that is meant to remove transcripts should use the delete operation.